For a per-session file listing in Claude Managed Agents, the session ID acts as the scope of the request. PHP code therefore passes an ID like `sesn_abc123` under the name `scopeID:`, adds `betas: ['managed-agents-2026-04-01']`, and reads the files from `->data` on the result. The method that accepts these two named arguments is `$client->beta->files->list()`, on the Claude PHP SDK's beta files client.

```php
$files = $client->beta->files->list(
    scopeID: $session->id,
    betas: ['managed-agents-2026-04-01'],
);
foreach ($files->data as $file) {
    echo "{$file->id}\n";
}
```